An agent that helps plan a product launch may discuss many side matters, while its owner wants stored notes about the launch schedule alone. One line of prompt text expresses that wish: "Only write down information relevant to the launch schedule in your memory system." Any subject can take the place of the launch schedule in that sentence. This is how a developer guides what Claude records with the memory tool of the Claude API, the client-side tool that stores and retrieves files across conversations.